Two colleagues at a developer-education company have opposite problems with Claude Code. Dev asks Claude to plan a workflow at the start of every big task and is tired of repeating it. Ines writes tutorials and needs to type the word `ultracode` in prompts without setting anything off.

Dev's answer is the `ultracode` setting, which has Claude plan a workflow for each substantive task without being asked. He can add `workflowSizeGuideline` to set the agent count Claude aims for in dynamic workflows.

Ines needs `workflowKeywordTriggerEnabled`, which lets the word `ultracode` in a prompt start a workflow. Setting it to `false` lets her type the word without starting one:

```json
{
  "workflowKeywordTriggerEnabled": false
}
```

All three keys can go in any settings file: user, project, local or managed.